**`image_search` in the `websearch` entry's `toolPolicy`**

`image_search` is the `toolPolicy` key for Brave image search in Claude Desktop on third-party (3P), a feature of version 20.10192.0 or later. Setting it to `"blocked"` on the built-in `websearch` entry in `managedMcpServers` disables image search alone, and ordinary web search keeps working. The helper path here is an example for macOS and Linux.

```json
{
  "managedMcpServers": [
    {
      "name": "Web search",
      "server": "websearch",
      "provider": "brave",
      "headersHelper": "/opt/org/bin/brave-headers",
      "toolPolicy": { "web_search": "allow", "image_search": "blocked" }
    }
  ]
}
```